**Which fields on a task notification can I rely on, and which might be missing? TypeScript Agent SDK.**

`SDKTaskNotificationMessage` is the message sent when a background task completes, fails or is stopped. Besides `type` and `subtype`, six fields are always present: `task_id`, `status`, `output_file`, `summary`, `uuid` and `session_id`. The rest are optional:

```typescript
run_id?: string;
tool_use_id?: string;
reason?: "worker_restart" | "unfinished_at_resume";
task_type?: string;
ambient?: boolean;
usage?: { total_tokens: number; tool_uses: number; duration_ms: number };
duration_ms?: number;
resource_links?: SDKMcpResourceLink[];
```

Notice that `duration_ms` appears twice, once inside `usage` and once at the top level. Some optional fields have version floors: `resource_links` needs Agent SDK v0.3.257, `reason` needs v0.3.273, and the top-level `duration_ms` needs v0.3.334 or later.